A systems administrator runs `/status` in Claude Code on a newly managed computer, and the word `HIPAA` isn't on the `Organization configuration` line. Before escalating, he can work through three causes in order.

First comes the wrong account or connection. The `Organization` line in `/status` should name his organization, and there should be no `API provider` line or `Anthropic base URL` line. The former appears only with a cloud provider or a Claude apps gateway, and the latter only when `ANTHROPIC_BASE_URL` is set.

Second is a blocked fetch of the organization policy. An `Organization policy` line in `/status` gives the cause; the fix is allowing `api.anthropic.com` through the proxy and restarting Claude Code.

Third, the HIPAA configuration may not be applied yet. He should ask the Primary Owner of the Claude Enterprise organization whether they have applied it.